Priya Nair, a financial analyst at a company on Claude's Enterprise plan, is tired of restating her job and preferred report format in every new chat. Her organization is one of the small number of Team and Enterprise organizations still on Claude's legacy memory experience, which generates memory from chat history.

To start using it, she opens Settings > Your Claude and switches the memory toggle on. In the older Settings layout, the same toggle is under Settings > Capabilities.

One condition comes first. Members of Enterprise plans can enable memory individually only when an Owner has enabled it for their organization. If Priya's Owner has not done so, she cannot turn memory on for herself and needs the Owner to enable it.